To show only the outcome of a Claude Agent SDK run, loop over the messages from `query()` and skip those that carry no `result`. The TypeScript test is `"result" in message`, and the Python equivalent is `if hasattr(message, "result"): print(message.result)`. One limit applies: this output leaves open whether Claude answered directly or handed the work to a subagent (a separate agent instance), so subagent invocation has to be detected as its own step.

```typescript
import { query } from "@anthropic-ai/claude-agent-sdk";

for await (const message of query({
  prompt: "Review the authentication module for security issues",
  options: { allowedTools: ["Read", "Grep", "Glob", "Agent"] }
})) {
  if ("result" in message) console.log(message.result);
}
```